# Five mistaken assumptions about operating Claude Managed Agents on Kubernetes

Each claim below concerns the self-hosted server and its sandbox pods, installed from the release archive's Helm charts.

**"A GKE upgrade can be rolled back if release 0.16.0 misbehaves."** GKE can't move a cluster back to an earlier minor version, so 0.16.0 installs stay on GKE 1.35 with automatic upgrades held. More generally, the Agent Sandbox add-on requires 1.35.2-gke.1269000 or later, and installs before 1.36.3-gke.1767000 use its `v1alpha1` API, where an automatic upgrade can break sandboxes.

**"The chart installed, so the Helm version is fine."** On GKE 1.36.3-gke.1767000 or later, Helm 4.0.0 through 4.1.0 installs the sandbox chart, yet a later `helm upgrade` can be refused. Use a version outside that range.

**"Volumes left by deleted sessions will survive an upgrade."** Some earlier releases keep them, and upgrading from such a release deletes them for good. Needed files have to be copied out first.

**"Archiving and deleting free storage equally fast, and always."** The dispatcher, which assigns sandbox pods to sessions, usually removes the `/workspace` volume about 5 minutes or less after a session is archived (do this once its turn ends) or ended by an error. After a deletion, it usually takes up to 20 minutes. Nothing is freed while the server is unreachable or is refusing the dispatcher's environment key.

**"`runc` isolates sandboxes as well as gVisor."** On an EKS, AKS or generic cluster whose nodes can't run gVisor or Kata, `runc` is an available fallback, but sandboxes then share the node's kernel and are less isolated. The normal setup for `platform: generic` is a RuntimeClass for gVisor or another sandboxed runtime, with its name in `runtimeClass.name`.